**Q: I extracted entities and relations with Claude, but cross-document questions come back empty. Is extraction the only thing that could be wrong?**

No, two earlier stages both have to work. The Claude Cookbook knowledge graph guide illustrates this with "Which locations are connected to people who flew on Apollo 11?" First, extraction must have found the edges in their separate documents, such as person→mission in one and person→location in another. Second, entity resolution, the step that merges different names for the same entity into one canonical node, must have unified the person nodes so that those edges meet.

If "Edwin Aldrin" and "Buzz Aldrin" stay separate, edges attached to one name don't meet edges attached to the other. Check that both kinds of edge exist, then look at connected components: fragmented islands suggest variants that should have merged but didn't.